A genealogy startup wrote its own Playwright-based driver so that Claude can search parish record archives. During a test run, a results page changed in a way that no click or keystroke explains, and the log shows only a navigation step whose address begins with `javascript:`.

That address is the cause. In the browser toolset of the Claude Python and TypeScript SDKs (beta), a `navigate` call with a `javascript:` URL runs script in the page that is currently open. Leaving the `javascript_exec` member off, which is its default state, doesn't stop this, because the script arrives through `navigate`.

The driver, meaning the class that operates the browser for the toolset, must refuse `javascript:` URLs. A URL policy, the check that the SDK applies to the URL in each `navigate` call, can also refuse them before the call runs.